A secret can disappear if you roll back self-hosted Claude Managed Agents on Docker Compose and later upgrade again, since the repeated upgrade writes over files that may contain its sole copy. Guard against that by copying `.env` and `compose.config.yaml` out of the new Compose directory. The rollback edits then go into their counterparts in the old Compose directory, the stack's location before the upgrade.